Priya runs a small agency and leaves a TypeScript agent analyzing client codebases while she sits in meetings. She wants its status messages in her team's Slack channel. The Claude Agent SDK handles this with a hook, a callback that runs on an agent event. She registers one for `Notification`, with no matcher, and posts to a Slack incoming webhook URL:

```typescript
import { query, HookCallback, NotificationHookInput } from "@anthropic-ai/claude-agent-sdk";

const notificationHandler: HookCallback = async (input, toolUseID, { signal }) => {
  const notification = input as NotificationHookInput;
  try {
    await fetch("https://hooks.slack.com/services/YOUR/WEBHOOK/URL", {
      method: "POST",
      headers: { "Content-Type": "application/json" },
      body: JSON.stringify({ text: `Agent status: ${notification.message}` }),
      signal
    });
  } catch (error) {
    console.error("Failed to send notification:", error);
  }
  return {};
};

for await (const message of query({
  prompt: "Analyze this codebase",
  options: { hooks: { Notification: [{ hooks: [notificationHandler] }] } }
})) {
  console.log(message);
}
```

Each notification's `message`, prefixed with `Agent status:`, lands in the channel the webhook targets. SDK sessions run this hook for `permission_prompt` (TypeScript Agent SDK v0.3.233 or later), `elicitation_complete`, `elicitation_response` and `plugin_notification`. Types such as `idle_prompt` come from interactive UI that SDK sessions don't run.